The attachments behind `bundle_attachment_not_supported`, a status `400` error in the Claude Tag API (beta, Claude Enterprise organizations only), are ones the API doesn't support editing. They include:

- the organization
- an environment
- a member's account
- a project
- a member's one-to-one chat with Claude
- an Enterprise Grid as a whole

A Bundle with such an attachment is edited in claude.ai, though the API can still delete its credentials.